For a desktop app that tidies up a photographer's archive, Claude needs to run shell commands, edit caption files and remember the photographer's naming habits between sessions. The developer asks which of these abilities stay within the zero data retention (ZDR) arrangement that the company already has for the Claude API.

Three client-side tools on `/v1/messages` fit:

- The bash tool (`bash`) handles the commands and runs in your environment.
- The text editor tool (`text_editor`) handles the file edits and also runs in your environment.
- The memory tool (`memory`) holds the naming habits in client-side storage, where you control data retention.

All three are eligible for Legacy ZDR, for Enterprise Frontier Safeguards ZDR (EFS ZDR, in beta) and for HIPAA readiness. How long the remembered notes last is therefore the app's own decision.